**I want Claude Code to refuse database writes. My PreToolUse hook spots them fine, but what JSON do I send back?**

Return a `hookSpecificOutput` object that names the event, sets `permissionDecision` to `"deny"`, and gives the reason in `permissionDecisionReason`:

```json
{
  "hookSpecificOutput": {
    "hookEventName": "PreToolUse",
    "permissionDecision": "deny",
    "permissionDecisionReason": "Database writes are not allowed"
  }
}
```

All three fields sit inside `hookSpecificOutput`. This differs from events such as `PostToolUse` or `Stop`, which use a top-level `decision: "block"` with a `reason`. For `PreToolUse` in Claude Code, the decision field is `permissionDecision`, and `"deny"` is the value that stops the tool call before it runs. The other values that field accepts are `allow`, `ask`, and `defer`.